**Drafting the message to your Anthropic account representative about Access Transparency**

Access Transparency gives eligible Claude Platform customers an audit record, delivered through the Compliance API Activity Feed, of Anthropic personnel viewing their covered content. The account representative is the contact for requesting it, for learning whether it is already on, and for talking through a platform use case. A little preparation keeps the message short.

**State what kind of deployment you run.** If your product serves Claude to your own end users, you are a platform deployment, and a request will not obtain the feature. Attaching a customer-managed encryption key can turn it on instead. Mention Enterprise Frontier Safeguards if you offer it to customers, because different guidance on when and where Access Transparency turns on applies in that case.

**Ask for the enrollment date.** That date marks the start of reliable coverage: human access to content written to the Claude API on that day or later. You might see events for older content, but nothing guarantees them.

**Leave access terms out of the request.** Enabling the feature does not alter why Anthropic staff may view content. Those purposes come from your agreement with Anthropic and the Usage Policies at https://www.anthropic.com/legal/aup, with the feature or without it.

A sample for a company that uses the Claude API only in internal tools:

> Our organization calls the Claude API from internal applications and does not serve Claude to outside end users. Is Access Transparency enabled for us? If it is, what is our enrollment date? If it is not, we would like to request it.